**Is an empty struct pointer valid for `OfAlwaysAllow` in Go?**

*Reviewing a PR that passes `&anthropic.BetaManagedAgentsAlwaysAllowPolicyParam{}`. It looks unfinished to me.*

The PR is correct for the Claude Go SDK v2 (API version `2026-10-21`). That beta struct's only field was a `Type` with one possible value, which v2 makes a constant, so nothing remains to fill in. As a member of a union, a pointer to the empty struct works:

```go
OfAlwaysAllow: &anthropic.BetaManagedAgentsAlwaysAllowPolicyParam{}
```

Structs of this kind also have a constructor in v2. For this one it is `NewBetaManagedAgentsAlwaysAllowPolicyParam()`.